Some answers from a home-renovation estimator look as though the stronger model that normally plans them never weighed in. The developer searches the logs for failures and has no idea where one would show up.

With the Claude API advisor tool (beta), a failed consultation is reported inside the `advisor_tool_result` block. The block's `content` becomes `advisor_tool_result_error`, and its `error_code` gives the reason. There are seven possible values: `max_uses_exceeded`, `prompt_too_long`, `too_many_requests`, `overloaded`, `unavailable`, `execution_time_exceeded` and `model_not_found`. The first appears when a request goes past the optional `max_uses` cap on the tool definition.

A few lines with the Python SDK make these failures visible:

```python
for block in response.content:
    if block.type == "advisor_tool_result":
        if block.content.type == "advisor_tool_result_error":
            print("advisor failed:", block.content.error_code)
```

The check has to inspect `content`, because the block type is identical for successes and failures.